To guess which actions need a human nod, a theatre's rehearsal-scheduling app keeps a hand-written list of tool names in its Java code. The list keeps missing calls that the Claude Managed Agents session is holding.

The event itself gives the answer. A tool call pauses for the client's decision in two situations: under `always_ask`, or under `auto` when no determination was made. In both, the tool-use event carries the evaluated permission `BetaManagedAgentsAgentEvaluatedPermission.ASK`, so the app can test that value and drop its list.

```java
var ask = Optional.of(BetaManagedAgentsAgentEvaluatedPermission.ASK);

// for each event from the session's stream
if (event.isAgentToolUse()) {
    var call = event.asAgentToolUse();
    if (call.evaluatedPermission().equals(ask)) {
        System.out.println("Waiting for a decision on " + call.name());
    }
}
```

A paused call is answered by sending a `BetaManagedAgentsUserToolConfirmationEventParams` with the call's `id()`. MCP tool-use events need the same test.